**Q: Building a live activity feed for a coding agent. What request setting and display rule give me every progress update from Claude Opus 5.6?**

Two steps cover it. First, send this `thinking` setting together with the `thinking-display-updates-2026-08-18` beta:

```text
thinking: {"type": "adaptive", "display": "updates"}
```

Second, show users the `text` blocks and each `thinking` block that has text.

Both block types matter because Claude Opus 5.6 puts its plan and most short updates in `text` blocks, while updates longer than a sentence or two go in progress-update `thinking` blocks, which are empty by default. With this beta setting, each progress-update block holds a summary of its update, and the model's reasoning remains hidden from the feed.